The founder of a small software startup is preparing a board presentation and has been asked whether adding a language model to a product has ever moved a comparable company's business numbers. He needs a named example with figures for growth, income and retention.

The Claude case study on tl;dv, a small European meeting intelligence company, reports three such results from integrating Claude. New customer sign-ups grew 300%. Revenue increased 500%. Monthly customer churn, the share of customers who leave each month, decreased by 20-30%. The case study says these figures reflect the enhanced value users were deriving from the platform. On his slide, the founder should attribute the numbers to the case study and keep churn as the 20-30% range in which it was given.